Who made a given attestation in Security posture? An Enterprise Admin API key can read the answer, provided the endpoint returns it for that Claude Enterprise organization and the key's scopes qualify. Holding just `read:compliance_org_data`, the scope that reads Security posture, doesn't qualify; it has to be paired with `read:compliance_user_data`. The single-scope alternative is the audit scope, `read:org_audit`.